An engineering manager, Farid, has asked a developer to get their Claude agent checked before launch. He wants to know what will come back and how to tell blockers from lesser concerns.

The verifier agents in the Agent SDK Development Plugin, `agent-sdk-verifier-py` for Python and `agent-sdk-verifier-ts` for TypeScript Agent SDK applications, produce reports with the same five parts. The overall status is PASS, PASS WITH WARNINGS or FAIL. Critical issues are the problems that prevent functionality. Warnings point to suboptimal patterns; they don't prevent functionality but indicate areas for improvement. A list of passed checks shows what is already in order. Finally, specific recommendations come with references to the SDK documentation. Farid can read the status first, treat critical issues as the blockers, and hand the warnings and their documentation references to the developer.